**Legends, series limits and pie labels**

Once data runs past 6 series, it goes into several charts or into a table. For smaller charts, legend position follows the type: the bottom for a line or bar chart of 4 series or fewer, and the right side for a pie of 6 slices or fewer. In either case the legend stays within the chart's boundary and clear of the plot area. Percentages on a pie are printed on the slices themselves, since the legend alone is not enough. Anthropic's `competitive-analysis` skill in the anthropics/financial-services repository sets these rules for competitive landscape decks.